**Worked example: one coding session under Anthropic's controls**

This hypothetical session illustrates the coding-stage controls that Anthropic Deputy CISO Jason Clinton described on July 21, 2026. His threat list has three entries: a compromised or prompt-injected agent making a malicious change, supply-chain and dependency poisoning ingested by an agent as trusted input, and familiar application vulnerabilities at higher volume. Each control in his article maps to one or more of them.

1. **The engineer starts an agent on a remote virtual machine (VM).** Anthropic moved coding onto such VMs, a shift Clinton calls relatively painless, and gained control and visibility over laptops alone. Hard identity boundaries also help contain the blast radius.
2. **Claude generates code.** Secure coding guidelines live in CLAUDE.md files and references to org-wide skills, so they apply at generation. Such guidelines used to be hard to enforce and were rarely standardized.
3. **Review happens in the session.** Because a security guidance plugin is installed, Claude reviews conversation and code along the way, proposing improvements and addressing common vulnerabilities. The step matters because, as Clinton concedes, encoded guidelines do not make all code perfect.
4. **The agent reads untrusted input carrying a prompt-injection payload.** Suppose the injected instruction tells it to send data to an outside site. Agent traffic on the VM is egress-allowlisted, meaning outbound traffic goes only to approved destinations. The instruction cannot reach arbitrary places on the internet, and the remaining exfiltration paths are a small set of monitored services.
5. **An agent discovers a new bug class.** The relevant guideline file is updated to prevent that class from recurring in future code, which closes the loop.